**Our brand voice is short and formal. How do I shape the remarks that Claude Opus 5.6 makes ahead of calling a tool?**

You have two levers in the Messages API. Describe the style and content you want in the system prompt, and provide `<examples>` in your prompts that show the kind of remark you're after. Both guide the natural-language `text` block that often precedes a `tool_use` block (the tool call) when `tool_choice` is `auto`.

Treat this as guidance and not as a fixed template. Claude Opus 5.6, like other Claude models, might use various phrasings and approaches when it explains its actions. Your code should handle these remarks the way it handles any other assistant-generated text, and it shouldn't depend on specific formatting conventions in them.